**The message text of `repository_writable`**

When the Claude Tag API (beta; Claude Enterprise organizations only) sets `error.details.error_code` to `repository_writable`, the status is `400` and the message reads:

```text
read_only_repositories: the bundle grants write access to what an entry names; send `repositories` too; `details.repositories` lists each one
```

The request contained only `read_only_repositories`, and an added entry names a repository to which the Bundle currently grants write access. Supplying both lists makes that repository read-only. Removing the entries listed in `error.details.repositories` keeps the write access in place.